# Design note: what server-side fallback leaves to the application

**Context.** Our assistant calls the Claude API with server-side fallback, a beta enabled by the header `server-side-fallback-2026-07-01`. On a refusal, the API can retry the request on a model chosen through the `fallbacks` field. This note lists the gaps that our own code has to handle.

**Message threads.** For a request on a message thread, the API might skip a fallback model. When we need to fall back to a skipped model, we send the full conversation without a thread.

**Schemas.** Some requests that use structured outputs or strict tool use get no fallback. Code paths that send a schema therefore have to expect a refusal even with `fallbacks` set, and they log `stop_details` and `usage.iterations` so that we can find the cause.

**Effort and thinking.** A value unsupported by the fallback model drops to that model's default, and no error tells us so. If a fallback answer ignores our effort or thinking setting, the fix is to set the field on that model's `fallbacks` entry.

**Capacity errors.** The fallback mechanism reacts to safety classifier refusals and nothing else. Rate limit and overload errors are returned to us, so the existing retry code stays in place.

**Decision.** We enable `fallbacks`, add a path that resends without a thread, specify effort and thinking per entry where needed, and keep refusal handling and error retries in the client.